`name` is the only required field in a Claude Code plugin manifest, the optional file at `.claude-plugin/plugin.json`. It namespaces the plugin's skills in the form `/plugin-name:skill-name`, which keeps them from colliding with anyone else's. With `"name": "svg-splitter-review"`, a skill runs as `/svg-splitter-review:<skill-name>`. The `version` field is not required, but a plugin should be versioned like any other dependency, because that is what makes updates and version tracking work across a team.